Eight tools for databases and collections appear in one Claude marketplace listing. Two names begin with "list": `list-databases` and `list-collections`. Three refer to properties of a collection: `collection-indexes`, `Collection-schema` and `collection-storage-size`. The last three are `find`, `insert-many` and `aggregate`. The listing that contains all eight is for Natoma, a plugin that connects Claude to an organization's internal tools, enterprise apps and data.